**Changelog for the Claude API?**

*Need dated entries. Writing a postmortem timeline and want to line it up against platform changes.*

Use the Release Notes at `https://platform.claude.com/docs/en/release-notes/overview.md`. That page lists changes to Claude Platform with their dates, including entries that add or change a model, a feature, a parameter or a default. For your timeline, read the entries around the period in question and note which of those four kinds of change touch your integration. Because the URL ends in `.md`, it returns Markdown, so you can pull it from a terminal:

```bash
curl https://platform.claude.com/docs/en/release-notes/overview.md
```